**Fixing a typo makes the plan fail**

Someone on a pet-boarding app's team noticed that an agent's instruction folder was labelled "Feedng schedule". They corrected the label in Terraform, and `terraform plan` failed.

The resource is an `anthropic_skill` in the Anthropic Terraform provider. Changing its `display_name`, or the `name` in its `SKILL.md`, does not edit the skill in place. It replaces the skill, and replacement deletes all of the skill's versions. The `deletion_protection` argument defaults to `true` and makes a plan containing such a change fail.

If losing every version is acceptable, turn protection off before making the change:

```hcl
resource "anthropic_skill" "feeding" {
  # other arguments omitted
  deletion_protection = false
}
```

Apply this first, and rename in a later apply, because the provider reads the setting from state. A changed `SKILL.md` name must also match the top-level folder in each `file` block's `path`.